Two names are on a film studio's list for the post-production team: an editor who has used Claude Enterprise for a year, and a colorist who starts next week. The developer's staffing tool has to handle them differently.

For the editor, the Admin API adds an existing member to a group. Send the `user_id` to `POST /v1/organizations/rbac_groups/{rbac_group_id}/members` using an Enterprise Admin API key with `write:rbac_groups`. The colorist belongs to none of the enterprise's organizations yet, and such a user gets a 404 there. The colorist's group goes in `rbac_group_ids` on the invite and is assigned on acceptance.

```python
import anthropic

client = anthropic.Anthropic()
group_id = "rbac_group_01UvWxYzAbCdEfGhIjKlMn"

client.beta.organization.rbac_groups.members.add(
    group_id, user_id="user_01AbCdEfGhIjKlMnOpQrSt"
)

client.organization.invites.create(
    email="colorist@example.com",
    role="managed",
    rbac_group_ids=[group_id],
)
```

This invite needs both `write:members` and `write:rbac_groups`. Organizations whose identity provider provisions users automatically (JIT or SCIM) cannot create invites through the API.